**Which agents do I have to check for `ant__` tool names before starting a Managed Agents session? Just the top-level one?**

Check three places. Claude Managed Agents (beta) refuses a new session with a 400 error if a custom tool whose name starts with `ant__` is on:

- the session's own agent, after any overrides are applied
- an agent in the `predefined_agents` list of `subagents`
- an agent in the `predefined_agents` list of `workflows`

That list is spelled `predefinedAgents` in Java and PHP and `PredefinedAgents` in C# and Go, where the parent fields are `Subagents` and `Workflows`. Sessions that already exist aren't affected. To fix an offending agent, update it with a `tools` list in which the tool has been renamed or removed.